The `step_up_authentication_succeeded` activity in the Claude Compliance API records that a user completed an additional identity check to confirm a sensitive action. It is returned by `GET /v1/compliance/activities` as a `StepUpAuthenticationSucceeded` object. Its `method` field names the verification method that the user completed, and the possible values are `"device_key"`, `"webauthn"` and `"unspecified"`.